Seeing `Context exceeds the 200k-token limit by 94k tokens — run /compact or /clear to continue.` in Claude Code does not always mean you have to type one of those commands. With default settings you can simply keep going and send the next message. Only if it comes back as `Prompt is too long` do you turn to that error's fixes. What makes the manual commands unnecessary is auto-compact, which stays enabled unless it has been switched off.